OneNote isn't supported by Claude's Microsoft 365 connector. With a work or school account, OneNote notebooks do appear in search results, but when Claude tries to read one, the attempt returns the error "mime type 'application/msonenote' is not allowed". The workaround is to export the pages or sections you need to Word or PDF in the same library, since Claude can read both of those formats.